Chloe hears that her platform team added a new plugin to the standard set she installed in Claude Code, yet nothing new shows up for her. Her company's marketplace doesn't auto-update by default, and she prefers to leave it that way.

Her set is a bundle plugin called `backend-standard`, whose manifest lists other plugins as dependencies, and she can update it manually in two steps. First, in a shell:

```bash
claude plugin update backend-standard
```

Then, in an open Claude Code session:

```
/reload-plugins
```

After the shell command updates the bundle, `/reload-plugins` installs the newly added dependencies. The alternative is turning on auto-update for the marketplace, which moves the bundle to its new version at the next auto-update; installing the added dependency that way requires Claude Code v2.1.319 or later.